**Steps of the Import from Claude wizard**

The **Import from Claude** wizard in Claude Desktop on third-party (3P) has three steps. **Chats** handles the user's claude.ai export, **Claude & Code** covers local sessions on the machine, and **Review** comes last. Any step that isn't needed can be skipped. A fourth step, **Duplicates**, appears after the import only when an imported project has the same name as one the user already has.